An ambulance service has HIPAA readiness enabled on its Claude API organization for patient transport summaries. Its fleet manager now wants Claude to analyze fuel receipts and tire costs, which contain no patient data. The request returns a `400` `invalid_request_error`: "The requested features are not available for HIPAA-configured organizations: code_execution."

The developer considers a new workspace or switching HIPAA readiness off for a day. Neither fits. HIPAA readiness is enforced at the organization level, and once enabled the configuration is permanent; an administrator can't disable it.

A workload that doesn't require HIPAA readiness but needs a refused feature such as `code_execution` should run in a separate organization. The fleet analysis moves to a general-purpose organization, and the transport summaries stay in the HIPAA-ready one, using only eligible features.